"Please put less work into your answers from now on." A developer of a home-brewing recipe app types that sentence into the conversation as a home-made way to dial Claude Sonnet 5.6 down after the recipe is designed.

The Messages API has a dedicated message for the job, called a per-message effort change (beta). It has `role: "system"`, empty `content`, and the new level in `output_config.effort`, and it is an entry in the `messages` array:

```python
messages = [
    {"role": "user", "content": "Design a pale ale recipe."},
    {"role": "assistant", "content": "Pale malt, Cascade hops, ale yeast."},
    {"role": "system", "content": [], "output_config": {"effort": "low"}},
    {"role": "user", "content": "Suggest a name for it."},
]
```

The request's top-level `output_config.effort` is left untouched. The request must also send the beta header `mid-conversation-output-config-2026-07-01`.